Three tickets land in one morning for the team behind a recipe-costing tool for restaurant groups. An update to a customer's settings was turned down, an option a teammate expected to see isn't there, and an API call came back with a numbered failure.

The team offers Enterprise Frontier Safeguards (EFS) to its customers on Claude Platform. Troubleshooting for a platform in that role includes three kinds of problem that match the tickets: refused changes, missing controls, and error codes. The team labels each ticket by kind and follows Anthropic's troubleshooting guidance for EFS platforms.

With error codes, the request that failed determines the meaning. A 403 or 404 error while registering an organization webhook endpoint calls for the webhook registration fixes. A 404 error while retrieving the user profile named in a status change event's `data.user_profile_id` means that the profile was deleted.